**`terraform apply` fails on GitHub Actions with federation environment variables**

*Anthropic provider, Claude API, GitHub Actions, federation configured through env vars. Apply fails. Why?*

The job's identity token is being presented twice. `terraform apply` connects once to plan and once more to apply, and by default the API accepts a GitHub Actions identity token only one time. The second connection therefore needs an access token kept from the first, and a federation profile is what saves that access token.

Replace the Workload Identity Federation environment variables with a profile. Save the identity token to a file, then write a profile naming your rule, service account, organization and token file. Store it as `configs/<name>.json` in the configuration directory and set `ANTHROPIC_PROFILE` to `<name>`.